Claude Tag handles a cross-channel post with the settings of the place where the request was made. When someone asks Claude in one Slack channel to post into another, Claude works with the access and instructions of the asking channel, not those of the target. Private channels are closed in both directions: from a private channel Claude doesn't post anywhere else, and no request made elsewhere gets Claude to post into a private channel.